The admin of a customer support chatbot selects the company's Amazon S3 bucket for a workspace in the Claude Console and saves. An error says that Enterprise Frontier Safeguards needs Anthropic Human Review off. She worries that the workspace is now half configured and starts drafting a rollback.

There is nothing to roll back, because a save that ends in this error changes nothing. The same holds for the related error saying that Anthropic doesn't offer Human Review of data in your own storage.

Enterprise Frontier Safeguards (EFS, in beta) offers customer-owned storage, which keeps a workspace's Sealed Safety Data in the customer's bucket. These errors point to two organization-level conditions. The organization needs Anthropic's approval to turn off Anthropic Human Review, and the organization's policy must not require Anthropic Human Review. She checks both before trying the save again.